**I figured Go, Rust and Java would all register several Anthropic SDK middleware the same builder-ish way. Do they?**

Java and Rust do, and Go differs. Middleware is the hook that runs your code around each request and response, and with more than one, you supply all of them when creating the client. Java and Rust chain one call for each middleware, under different method names. Go makes one call and passes the middleware as its arguments.

- Java: `.addInterceptor(first).addInterceptor(second)`
- Rust: `.middleware(first).middleware(second)`
- Go: `option.WithMiddleware(first, second)`

`first` and `second` stand for your own middleware. They run in registration order, so `first` wraps `second`: the "before" code of `first` runs first, and its "after" code runs last.